**Traveling, no VPN, and I'm the owner blocked by our Claude IP allowlist. Can I repair it from the hotel?**

Only if the way-back-in checkbox for the IP allowlist (beta) is already selected: **Allow admins to access this settings page from any IP address** in the Claude Console, or **Allow owners to access this settings page from any IP address** in claude.ai. If it is:

1. Open the Claude Console or Claude in a browser and click **Open IP allowlist**, or go to the Security page (**Organization and access** in claude.ai).
2. Click **Add it** to add your current address, or turn off the allowlist.
3. Click **Save** and confirm.

Access can take up to 15 minutes to come back. In Claude Enterprise, only owners and primary owners can do this.